CMEK use and CMEK approval are separate restrictions in the Claude Tag API (beta, Claude Enterprise organizations only). CMEK stands for customer-managed encryption key. An organization that uses one and tries to add to a Bundle gets `403` `compliance_configuration_restricted`, `400` `cmek_operation_unsupported`, or `400` `cmek_not_ruled_out`. An organization that is approved for CMEK, or whose setup leaves Anthropic unable to rule out such a key, gets `400` `cmek_not_ruled_out`. A restricted compliance configuration overrides both.